Andre inherited a remote MCP server for a museum's collections database, served at the path `/mcp`. Its `401` response never says where the sign-in details are, yet Claude connects, and the access log shows requests for addresses nobody linked to.

Those requests are Claude's fallback. When a `401` has no `resource_metadata` pointer, Claude infers the location of the protected resource metadata, the document naming the OAuth authorization server, by probing the MCP server's origin in this order:

```text
/.well-known/oauth-protected-resource/<your-mcp-path>
/.well-known/oauth-protected-resource
```

Probing works only when the platform serves `/.well-known/*` paths, so it should be treated as a fallback. The museum may move to a platform that can't serve them, so Andre adds a `WWW-Authenticate: Bearer resource_metadata=…` header to the `401` that points straight at the document.